**Q: I always figured a business page should open with our story so people trust us, and get to the details after. Does Anthropic's small-business plugin agree?**

No, it advises the opposite order. The content rewrite guide in the plugin's seo-ai-visibility skill says a page should answer its question in the first two sentences, stating immediately whatever the page is about. It gives two reasons: machines quote openings, and people read openings and leave if the answer is not there. The guide describes the story-first layout as the common mistake. In its words, most small-business pages do this backwards, with "three paragraphs of company history, then the answer, then a phone number in the footer."